A billing administrator at a logistics company opens the cost breakdown and sees several rows labeled "Private project," even though he knows those teams' projects. He suspects a permissions mistake.

He is looking at Organization settings > Usage > Spend by project, where project tags (in beta on Claude Enterprise) report spend. Projects on the new version of projects, itself in beta, appear as "Private project" in that section. Private projects are labeled the same way there and in the exported CSV, so the label doesn't point to an error. To make sense of the rows, he can use the "Group by" menu to select a tag such as `cost_code` and read spend by code. Viewing this page takes Primary Owner, Owner, or a custom role with Analytics view and Billing view access.